The skill-creator skill in Anthropic's financial-services repository states a key principle for progressive disclosure, its term for loading a skill's content into context in stages. The principle applies when a skill supports multiple variations, frameworks or options. In that case SKILL.md, the skill's main instruction file, keeps only the core workflow and the guidance for selecting among the options. Details specific to one variant, such as patterns, examples and configuration, move into separate reference files.